The ID token in Sign in with Claude (beta, Claude Platform) is what `auth.claude.com` returns to your back end in Step 3. To get it, the back end sends the code from the callback along with the PKCE code verifier, the random secret whose hash went out in Step 1. Receiving the token is not the end: Step 4 validates it, which includes checking the `nonce` you stored at the start, and Step 5 creates or links the user's account afterward.